**Quick way to get a sense of what journals in my area say about AI?**

Ask Claude for a survey of three. Claude Academy's AI Fluency for Scientists course (beta) has learners send this prompt in the chat they use for the course:

```
What are three journals in my field that have published AI policies? Link me to their policies, and give me an overview of what the policy is for each.
```

The prompt requests a link to each policy and an overview of each one. This is the first step of the exercise in lesson 21. The next step is a close look at the policy of a journal you would like to submit to. These rules differ between journals and change often, and the policy itself is the authority.